List Memory Versions on Amazon Bedrock is a beta endpoint for Claude Managed Agents memory stores. It is called as `GET /anthropic/v1/memory_stores/{memory_store_id}/memory_versions` and returns the version history of one memory store. Its single path parameter, `memory_store_id`, takes the ID of that store, a value that begins with `memstore_`. A request signed with AWS credentials looks like this:

```bash
curl https://bedrock.$AWS_REGION.amazonaws.com/anthropic/v1/memory_stores/$MEMORY_STORE_ID/memory_versions \
    -H 'anthropic-version: 2026-10-21' \
    -H 'anthropic-beta: managed-agents-2026-04-01' \
    --aws-sigv4 "aws:amz:$AWS_REGION:bedrock" \
    --user "$AWS_ACCESS_KEY_ID:$AWS_SECRET_ACCESS_KEY" \
    -H "x-amz-security-token: $AWS_SESSION_TOKEN"
```